`memory_store.created` is a Claude Managed Agents webhook type that fires when a memory store is created, either by you or by an Anthropic-operated process that clones one of your stores. `memory_store.archived` fires when a memory store is archived, and re-archiving an already-archived store emits nothing. No `memory_store.updated` type exists, and individual memories emit no webhook events.